**How many tools does the Etherscan connector for Claude have, and are they all `get_` something?**

The listing shows 17 tools, and 15 of them begin with `get_`. The two exceptions are `resolve_ens_name` and `render_etherscan_widget`. The `get_` tools are:

- `get_block_by_timestamp`
- `get_contract_abi`
- `get_contract_creation`
- `get_contract_source`
- `get_gas_oracle`
- `get_internal_transactions`
- `get_logs`
- `get_native_balance`
- `get_supported_chains`
- `get_token_transfers`
- `get_transaction_by_hash`
- `get_transaction_receipt`
- `get_transaction_receipt_status`
- `get_transaction_status`
- `get_transactions`

According to the Etherscan connector's listing in the Claude marketplace, every one of the 17 is read-only.